Calling `claude-fable-5-2` for an end customer under Enterprise Frontier Safeguards (EFS, in beta) on Claude Models on Google Cloud (Google managed) takes three values: the platform's project ID, the end customer's user profile ID, and an endpoint region. That region must be one for which the platform saved an EFS storage bucket. In Python, once the SDK's Google Cloud support is installed, the client class for this is `AnthropicVertex`:

```python
from anthropic import AnthropicVertex

project_id = "my-project"
profile_id = "uprof_011CZkZCu8hGbp5mYRQgUmz9"

client = AnthropicVertex(project_id=project_id, region="us")

message = client.messages.create(
    model="claude-fable-5-2",
    max_tokens=256,
    messages=[{"role": "user", "content": "Hello"}],
    user_profile_id=profile_id,
)

print(message)
```